One handler can be enough for a Python job that only needs to know that a Claude API call failed. A 4xx response, a 5xx response and an inability to connect all surface in the Anthropic Python SDK as raised exceptions, and each of those exceptions belongs to a subclass of the same class, `anthropic.APIError`.

```python
import anthropic

client = anthropic.Anthropic()


def ask(prompt: str):
    try:
        return client.messages.create(
            max_tokens=1024,
            messages=[{"role": "user", "content": prompt}],
            model="claude-opus-5-6",
        )
    except anthropic.APIError:
        return None
```